CLAUDE.md in anthropics/anthropic-sdk-rust has a rule of "one word for one thing" for the Anthropic SDK for Rust. A *response* answers an HTTP request, and a *reply* is the model's message. A *call* covers all its *attempts*. A field is either *missing* or *has the wrong type*. The API *rejects* a request, while a *refusal* comes from the model. The same rule tells writers to use *directory*, *symlink*, *platform*, *supports* and *queued*.